**`gcloud auth application-default print-access-token` for Create Session**

The command `gcloud auth application-default print-access-token` supplies the credential for Create Session requests (beta Claude Managed Agents endpoint, `/v1/sessions`) on Google Cloud (Anthropic managed). Its output, a Google Cloud access token, is placed in the `Authorization` header as a bearer token through shell command substitution. An Anthropic API key is not used on this route.

```bash
-H "Authorization: Bearer $(gcloud auth application-default print-access-token)"
```